**Q: Are "Part of the response never arrived" and "The response stream was malformed" the same problem in Claude Code?**

They are two different causes behind the `The response above may be incomplete.` notice. `Part of the response never arrived` means a stream event was dropped between the API and Claude Code, so a later event referenced content that never showed up. Before v2.1.281, that case ended the turn with `API Error: Content block not found`.

`The response stream was malformed` means an event arrived for a content block that had already finished, or arrived damaged: its data isn't valid JSON, its content is missing, or its content doesn't match the event's type. Before v2.1.284, invalid JSON after completed thinking, text or a tool call showed the parser's raw error instead.